**What kind of bug shows up most often when people build on Zoom's APIs?**

According to the Zoom plugin, a partner-built Claude plugin in Anthropic's knowledge-work-plugins repository on GitHub, it is token and scope errors. The plugin's general skill contains a use-case guide called "Token and Scope Troubleshooting", and that guide describes these errors as the most common failure mode across Zoom REST API integrations and SDK backends. Its title even carries the label "Highest-Frequency Pattern". The guide lives at `partner-built/zoom-plugin/skills/general/use-cases/token-and-scope-troubleshooting.md` and walks through a triage checklist followed by common fix patterns.